Claude Opus 4.8 is a Claude model with particular strengths in four areas: long-horizon agentic work, knowledge work, vision, and memory tasks. For teams upgrading from the previous Opus release, it performs well on prompts that were written for Claude Opus 4.7, with no edits required. Certain behaviors, such as response length, effort level, and how readily tools get called, are the ones that most often need tuning afterward.